Freeing a work item requires its id, and the real one is available: the poller passes it to `on-work.sh` in `ANTHROPIC_WORK_ID`. If that value were stored with every dispatch and every refusal, nothing would need to be assumed. As it stands, Anthropic's openshell-policy quickstart relies on the Managed Agents session id being equal to the work id, which held in testing but which its ARCHITECTURE.md describes as observed rather than promised by any documented contract. The command that depends on this equality is `resume`.